Removing a single message from a Zoom Contact Center inbox and removing several messages are separate permissions in the granular OAuth scopes reference of the Zoom plugin for Claude. One message calls for the singular resource name, `contact_center:delete:inbox_message:admin`, whereas multiple messages call for the plural, `contact_center:delete:inbox_messages:admin`. Reading makes no such split: both the account-wide list and the per-inbox list of messages are mapped to `contact_center:read:inbox_messages:admin`.